**Does my cURL version matter when I call Claude on Amazon Bedrock with `--aws-sigv4`? I want to use Claude Haiku 4.5, and its ID has a colon in it.**

It matters in exactly that case. When the model ID contains a colon, use cURL 8.9.0 or later, which signs that path correctly. On the `bedrock-runtime` endpoint the model ID is part of the URL path, `/model/{model-id}/invoke`, so the colon lands in the path that cURL has to sign with AWS SigV4.

Claude Haiku 4.5's base ID, `anthropic.claude-haiku-4-5-20251001-v1:0`, ends in `:0`, so it falls under this rule. The same goes for the IDs of the deprecated Claude Opus 4.5, Claude Opus 4.1 and Claude Sonnet 4.5. An ID such as `global.anthropic.claude-opus-5-6` has no colon.